**An unexpected prompt before writing to a write-list path**

If Claude Code asks for approval before a command writes to one of the sandbox's write-list paths, check whether the sandbox is turned on yet unable to run. Since October 22, 2026, when version 2.1.309 was released, that combination has had two effects. Falling back to unsandboxed execution is refused, and a prompt precedes writes to those paths. The prompt applies to commands that the settings exclude from the sandbox.